**I'm auditing a harness that mixes Claude models within a conversation. To save time, can I look for preserved-thinking problems only on the requests where `model` changes?**

No, scan and measure all turns. A prefix break means the content ahead of a replayed `thinking` block was changed, and a downgrade can mask one for a request. The Claude API checks first whether the current model can read the block. If an older model can't, the block is never compared against the history, so the switch turn shows only `model_binding_mismatch` even when it also carried an edit. The break appears later, on the next Claude Fable 5.1 turn. An audit limited to switch turns can thus report a conversation as free of edits when it has one.